**Checking the output of built-in and plugin-managed skills**

Adding a check to a built-in Claude Code skill, or to a plugin-managed one that is overwritten on update, calls for chaining, in which one skill invokes another. Writing the check into such a skill's own body is off-limits, according to Delba de Oliveira's article of July 22, 2026. That in-body approach requires control of the SKILL.md file, which holds for skills you authored and for project-level installs you can edit. The pattern restricted in this way is embedded verification.